An application that was satisfied with Claude Sonnet 4.6 at `high` effort can find comparable results on Claude Sonnet 5 one step below that newer model's default. Claude Sonnet 5 runs at `high` on the Claude API and Claude Code unless told otherwise, so the cheaper level has to be requested. That level is `medium`, and it is passed through `output_config.effort`, the Messages API parameter that trades response thoroughness against token efficiency.